**Q: How does my server identify itself in Linked billing? Our identity provider is fairly niche and I don't see it among the listed options.**

In Linked billing, the Claude API beta where customers pay for Claude usage through their own organization, your back end establishes its identity with short-lived tokens. Those tokens come from an identity provider that you run or choose, and they are accepted through Workload Identity Federation. You need such a provider in place before you set up the app.

Being absent from the listed identity providers isn't a blocker. Any provider that speaks OpenID Connect can be registered as a federation issuer, and your back end then uses the tokens that it issues.